**Archiving a tunnel's certificate**

A certificate that needs archiving is addressed by its tunnel's ID and its own ID, with `/archive` appended to the path and POST as the method:

```http
POST /v1/tunnels/{tunnel_id}/certificates/{certificate_id}/archive
anthropic-beta: mcp-tunnels-2026-06-22
```

Anthropic requires the `anthropic-beta` header here because the endpoint belongs to its Tunnels API, which is a research preview and can change without any deprecation period. In the Certificates resource, this call goes by the name Archive Tunnel Certificate.